On a screen-share, a developer at a community-theater box-office app is guiding a teammate who sees no obvious place to paste JSON. They have a finished policy that confines their existing AWS KMS key to chosen Claude workspaces.

For Anthropic CMEK, the change is made in the AWS KMS console at https://console.aws.amazon.com/kms:

1. Open the key and click the **Key policy** tab.
2. Click **Switch to policy view** if it appears.
3. Click **Edit**.
4. Replace the JSON with the new key policy.
5. Click **Save changes**.

Step 2 is conditional, so the teammate skips it when the option isn't shown. Before saving, they confirm that the `AllowAnthropicCMEKCrypto` statement contains the Anthropic organization ID and the compartment ID (the identifier from the Claude Console's Data retention page) of every workspace using the key, since an unlisted workspace can't use it. If the key already protects data, the policy needs one more statement.